**Q: Best way to install rust-analyzer for the Claude Code plugin?**

Use rustup. The README of rust-analyzer-lsp, the Rust language server plugin for Claude Code in Anthropic's anthropics/claude-plugins-official repository, marks rustup as the recommended installation method. The command adds rust-analyzer as a rustup component:

```bash
rustup component add rust-analyzer
```

The same README lists alternatives as well: Homebrew on macOS, the package managers of Ubuntu/Debian and Arch Linux, and a manual download of pre-built binaries. Of these options, rustup is the only one that the README labels as recommended.